A birdwatching app's identification agent gets asked about recent rare sightings and replies that it has no way to look anything up. The team runs self-hosted Claude Managed Agents, where internet access comes from two tools: `web_search`, which searches the web, and `web_fetch`, which reads pages. Both work through the server's inference provider, and both are off by default on a self-hosted server, which explains the agent's answer.

The operator checks that the provider supports the tools, confirms that any model gateway forwards them unchanged, and then adds this to the settings file and applies the change:

```yaml
web_tools:
  enabled: true
```

Once the tools are on, search queries and fetched URLs can carry text from a session to the search service that the provider uses and to the sites that the agent reads.